reels-caption-cta is a drafting skill in the Instagram Reels Skills - Automations.app plugin, which is listed in the Claude marketplace. CTA stands for call to action. The skill drafts three things for an Instagram Reel: authentic captions, relevant discovery context, and a single feasible next action. That next action is meant to be consistent with the actual video.